While its stdout or stderr isn't being read, a runner in a Claude Code self-hosted environment (public beta, Team and Enterprise plans) retains only the newest 256 KiB of lines for that stream and drops the rest until reading resumes. The runner stays up, so restarting it is unnecessary. You can find the dropped lines in the file given to `--log-file`, provided you passed that flag. The runner reports the event in a `[runner:log]` line ending `was paused or too slow`.